# Worked example: two `verify` skills in one Python Claude Agent SDK session

A developer runs an agent over two sibling repositories and passes them through `add_dirs` (the TypeScript equivalent is `additionalDirectories`), first `../api` and then `../web`. Each repository has its own skill in `.claude/skills/verify/`. No enterprise, personal or project skill uses that name.

**Working out the names.** A skill you wrote is normally listed by its directory name, and a plugin skill as `plugin:skill`. A skill in an added directory gets a prefixed name when it clashes with an enterprise, personal or project skill, or with one from a directory added earlier. The `../api` skill came first and keeps `verify`. The `../web` skill clashes with it and becomes `web:verify`. This naming requires Claude Code v2.1.309 or later.

**Running a skill outside the list.** The project also has a user-invocable `security-check` skill. The developer leaves it out of `skills`, so Claude can't invoke it through the Skill tool in the main conversation, and runs it directly by starting the prompt with `/security-check`. Dispatch by name doesn't depend on the `skills` option.

```python
import asyncio
from claude_agent_sdk import query, ClaudeAgentOptions


async def main():
    # add_dirs omitted here for brevity
    options = ClaudeAgentOptions(skills=["verify", "web:verify"], max_turns=2)
    try:
        async for message in query(prompt="/security-check", options=options):
            print(message)
    except Exception as error:
        print(f"Session ended with an error: {error}")


asyncio.run(main())
```

**Handling the turn limit.** Two turns may be too few. A command that reaches `max_turns` ends the query with an error result instead of `success`, so the loop sits inside `try`/`except`. Setting `max_turns` high enough for the work to complete is the other remedy.